The cold-start-interview skill in the privacy-legal plugin of Anthropic's claude-for-legal repository interviews a privacy team and writes its practice profile, a configuration file that the other skills read. Once that file is written, the skill tells Claude to ask "Want to see what I can help with?" and, if the user agrees, to show a tailored list of the concrete things the plugin does best instead of a generic template. The list is meant to be specific. Claude is to skip this step when the user already named a concrete first task during the interview.